**Q: I wrote a `canUseTool` function expecting it to see every single tool call, but it's skipped most of the time. What's going on?**

That is how it's designed. In the TypeScript Agent SDK, the `canUseTool` option for `query()` is a custom permission function that runs only when the permission flow falls through to a prompt. It is not invoked for calls that were already auto-approved by `allowedTools`, by allow rules, or by `permissionMode`.

So if a tool is listed in `allowedTools` and its calls are auto-approved, your function never sees them. Check those three places when it seems to be bypassed.

There is one exception on the approval side: an allow rule doesn't pre-approve the actions that no mode auto-approves. The option's type is `CanUseTool`, and its default is `undefined`.